**New to self-hosted Claude Managed Agents. Can I combine an allowlist and a blocklist for web browsing, and keep huge pages from flooding the model?**

Choose one list, because the two shouldn't both be set. `web_tools.allowed_domains` names the only domains that agents can read through the `web_search` and `web_fetch` tools, and each entry includes its subdomains, so `example.com` covers `docs.example.com`. `web_tools.blocked_domains` instead names domains that no agent can read through those tools.

For page size, set `web_tools.max_content_tokens`, which caps how many tokens of one fetched page `web_fetch` returns to the model. It has no default value. Setting any of these three also makes `web_tools.enabled` default to `true`, which turns the web tools on.